**`data.id` in an `external_storage` event**

In `external_storage.failed` and `external_storage.recovered`, two events from Claude API organization webhooks (beta), `data.id` holds the ID of the customer-owned storage bucket involved. It starts with `estrg_`. Once the handler has returned `2xx`, it passes that value as `external_storage_id` to `GET /v1/organizations/external_storage/{external_storage_id}`. The call is authenticated with an Admin API key or an `org:admin` token and carries the `efs-2026-10-01` beta header:

```http
GET /v1/organizations/external_storage/estrg_01SDCCSbTxrXDpWc1phhtcfK
anthropic-beta: efs-2026-10-01
```